**Q: I thought Claude Code always connects plugin MCP servers at launch. Today one shows `cached` in `/mcp` and another wasn't connected. What's going on?**

Automatic connection is the normal behavior: at session startup, Claude Code connects the MCP (Model Context Protocol) servers of enabled plugins. Two exceptions match what you describe.

A remote plugin server, meaning one that uses the HTTP or SSE transport, can show the `cached` status in `/mcp` instead if you have used it before.

A stdio plugin server gets skipped after a recent failure. When its connection failed less than 15 minutes earlier, Claude Code skips the connection. Check which transport each of your two servers uses, and whether the stdio one failed within the last 15 minutes.